Cross-session memory in the Agent SDK workshop's guided demo, a Python agent on the Claude Agent SDK, consists of two complementary pieces. The `save_memory` tool writes memories; a tool is something the model chooses to call, so the agent decides what to keep. A `UserPromptSubmit` hook reads them; a hook is a Python callback that the SDK fires automatically, and this one loads `memory_store.json` and injects the stored memories into the model's context. Memory in the demo needs both halves.